**Getting a file ID for data that lives on an MCP server (Python)**

Data exposed by a Model Context Protocol (MCP) server can reach the Claude API either inline, as a message content block, or as an uploaded file with its own ID. For the upload route, a Python application reads the resource by URI through its MCP client, converts it into a file object, and passes that object to `client.files.upload()` on an `AsyncAnthropic()` client. The ID is then read from `uploaded.id`. The conversion step is `mcp_resource_to_file`, whereas the inline route uses `mcp_resource_to_content`.

```python
from anthropic.lib.tools.mcp import mcp_resource_to_file

file_resource = await mcp_client.read_resource(uri="file:///path/to/data.json")
file_obj = mcp_resource_to_file(file_resource)
uploaded = await client.files.upload(file=file_obj)
file_id = uploaded.id
```